Because the proxy container in a Claude Platform MCP tunnel (research preview) runs as a non-root user, a TLS key set to mode `0600` is unreadable to it and the proxy exits. Running `chmod 644 data/tls.key` lets the container read the key. You can recognize this failure by its message, `open /data/tls.key: permission denied`.